**Q: With the Cloudflare Containers demo for Claude Managed Agents, the environment key stays out of the containers, doesn't it?**

It does not. In the `cloudflare-containers/` self-hosted webhook demo in Anthropic's claude-quickstarts repository, a Cloudflare Worker starts a Cloudflare Container for each session, and the container runs this command:

```
ant beta:worker run
```

As in the `docker/` poller demo, the environment key, which is the credential for the self-hosted environment's work queue, goes into the container. The quickstart's README says to use this variant only when sessions trust each other.